**`sso.claude.com` and the WorkOS hosts for Claude Code**

`sso.claude.com` is part of the browser sign-in flow for Claude Code in organizations that use single sign-on (SSO), and those sign-ins can fail if a proxy blocks it. `api.workos.com` is also required in the browser used to sign in. `auth.workos.com` is conditional: it is needed when the redirect URI or Assertion Consumer Service (ACS) URL in the identity provider's SSO settings for Claude is on that host. `setup.workos.com` serves the pages that open when someone sets up or manages SSO or SCIM provisioning from claude.ai's organization settings.